`setExternalAudioSource` is the method that registers a virtual microphone in the Zoom Meeting SDK for Windows, as shown in the "Send Raw Data" guide of the Zoom plugin (partner-built/zoom-plugin in anthropics/knowledge-work-plugins). It is called on an `IZoomSDKAudioRawDataHelper*` returned by `GetAudioRawdataHelper()` and takes an implementation of `IZoomSDKVirtualAudioMicEvent`. The guide joins the meeting after this call, and the custom audio then serves as the meeting "microphone". `ZoomSDKVirtualAudioMic` below is the guide's own implementation class.

```cpp
ZoomSDKVirtualAudioMic* virtualMic = new ZoomSDKVirtualAudioMic("my_audio.wav");
IZoomSDKAudioRawDataHelper* audioHelper = GetAudioRawdataHelper();
audioHelper->setExternalAudioSource(virtualMic);
meetingService->Join(joinParam);
```